**Assessing Readiness Before the First AI Pilots**

Chapter 06 of Anthropic's Enterprise AI Transformation Guide carries the title "Your AI transformation starts today." Its opening claim is that a successful transformation begins with two things: an accurate assessment of what the organization can currently do, and a clear understanding of the path forward. For that reason it advises organizations to evaluate honestly where they stand before embarking on their first few pilots.

The tool that Anthropic offers for this evaluation is an organizational readiness assessment matrix. It rates an organization on eight dimensions:

1. Executive commitment
2. Data infrastructure
3. Technical capabilities
4. Change management
5. Cross-functional collaboration
6. AI/ML maturity
7. Risk and compliance
8. Budget and resources

Each dimension receives a score from 1 to 6, and those scores fall into three named levels. A score of 1 or 2 is called "Building foundation," a 3 or 4 is called "Growing capability," and a 5 or 6 is called "Transformation ready." With eight dimensions, the lowest possible total is 8 points and the highest is 48.

The matrix looks at leadership, funding and teamwork as well as technology, and the guide likewise describes transformation as something that goes deeper than automating tasks. In Anthropic's account, AI-first organizations make better decisions faster, experiment continuously, and unlock insights buried in decades of institutional knowledge. The guide adds that such organizations turn every employee into a power user and every process into an opportunity for innovation.